Agreeing to data retention terms is part of attaching an AWS KMS key to a workspace for one group of Claude Platform organizations. In the Claude Console they choose the workspace, then **Standard data retention**, which reveals the **Encryption key** setting. Having picked the customer-managed encryption key (CMEK) and clicked **Save**, they click **Accept** on the terms. The resulting attachment is permanent. Both additions apply to organizations that have legacy zero data retention, known as Legacy ZDR.